**How do I see the traffic between my MCP App view and Claude?**

*Chrome's console shows nothing about the protocol while I debug my app tool.*

The messages are probably hidden by the console's log level. To troubleshoot app tools (tools that you register in an MCP App view for Claude to call), open developer tools and watch the messages between the view and Claude. The MCP Apps SDK writes these protocol messages with `console.debug`, and Chrome displays that output at the **Verbose** level, so turn that level on.

This matters because some failures throw no exception in the view. For example, an error in the view's response to `tools/list` about an outdated zod schema appears at **Verbose**, in a line that starts with `Sending message`.